A consultant who maintains Terraform for several small businesses inherits a configuration and cannot tell whether a client's Bundle is attached to a single Slack channel or to a Slack workspace. The Anthropic Terraform provider (`anthropics/anthropic`) answers this through the `anthropic_beta_claude_tag_bundle_target` data source, which represents one such attachment, called a Bundle Target.

Its read-only `type` attribute is a String with two available values: "slack_channel" and "slack_workspace". The value tells him which kind of target the Bundle is attached to.

```hcl
data "anthropic_beta_claude_tag_bundle_target" "client" {
  bundle_id = "capp_..."
  target_id = "btgt_..."
}

output "target_type" {
  value = data.anthropic_beta_claude_tag_bundle_target.client.type
}
```

Because `type` is read-only, he cannot set it in the data block. The provider's documentation also notes that more types of target can be added.